`async with ClaudeSDKClient(...)` and `query(...)` are the Claude Agent SDK's ways of running an agent. When migrating to Claude Managed Agents (beta), both map to creating a session and then sending and receiving events on it. The session is created with `POST /v1/sessions`, with `ant beta:sessions create` from the CLI, or in Python as shown here, where `agent` and `environment` were created earlier:

```python
session = client.beta.sessions.create(
    agent={"type": "agent", "id": agent.id, "version": agent.version},
    environment_id=environment.id,
)
```